**Start a Managed Agents session from the shell and keep its ID?**

*Have agent ID and environment ID in variables. Using `ant`. One-liner wanted.*

Call `ant beta:sessions create` and capture its output:

```sh
SID=$(ant beta:sessions create --agent "$AGENT_ID" --environment-id "$ENV_ID" --title "Task" --transform id -r)
```

`--agent` names the Managed Agent, `--environment-id` names the environment, and `--title` labels the session. The `--transform id -r` part extracts the bare `id` from the response, so no `jq` step is needed and `$SID` is ready for later `--session-id` flags. The `beta:` prefix makes the `ant` CLI set the right `anthropic-beta` header on its own.